Claude Fable 5.2 at `high` effort, tested before its release, trailed Claude Opus 5.5 at `medium` by 1.9 points (95% interval -3.6 to -0.2) on the DeepResearch Bench II research benchmark. That result covers the 44 tasks every setting answered and the judge fully graded, where Fable 5.2 cost $4.86 USD per task, 2.9 times the $1.68 USD of Opus 5.5. Anthropic's follow-up runs, with the search tool still cutting queries over 120 characters, showed a 0.9-point deficit on 43 tasks, with an interval that includes zero.